**Q: I heard you can log in to plugins using a Claude account now. When did that start, and is it a finished feature?**

Anthropic announced it on December 16, 2026, as a beta called Sign in with Claude for plugins. From that day, users could sign up for a supported plugin, or sign in to one, with their Claude account. Plugins are what connect Claude to apps and tools. The announcement had two sides: users got a way to create accounts and log in with the Claude account they already have, and developers got the ability to add Claude as a sign-in option for their plugin. It was labeled a beta at launch, and it applied only to plugins that support it.